Code that reacts to an idle session by listing its outputs at once may find nothing, even though the agent did write to `/mnt/session/outputs/`. In Claude Managed Agents (beta), an empty result at that moment should be followed by one or two more `files.list` attempts. The cause is a brief indexing lag: output files show up in the list around 1-3 seconds after `session.status_idle`.